**My Claude Code workflow failed partway through. Do I have to start it over from nothing?**

You can resume it. For a dynamic workflow run that is paused, stopped, or failed, open the run in `/workflows` and press `p`. Look at the footer of the progress view: if `p` isn't listed there, ask Claude to relaunch the workflow using the same script instead.

One condition applies. Claude Code will refuse to resume until the run's agents have exited, so a run you only just stopped may not be ready yet. After resuming, agents that had finished usually return their saved results.